The `api_key_id` dimension of Claude's Usage and Cost Analytics API (beta) holds a key's ID, and four kinds of usage leave it `null`: requests from the Claude Console, requests made with a Workload Identity Federation token, Claude Code usage after a sign-in without an API key, and Claude Managed Agents usage attributed to an Anthropic-managed service account. An `api_key_ids[]` filter includes usage with no API key once it has an empty entry, as in the second value here:

```text
api_key_ids[]=apikey_01Rj2N8SVvo6BePZj99NhmiT&api_key_ids[]=
```